**Why a stock count needs a date on it**

An inventory figure that is two weeks stale shifts the projected stockout date by the same two weeks. For that reason Claude is instructed to state when the count was taken. Stock on hand is one of eight details gathered for each product, alongside SKU, name, dated unit sales, unit cost, unit price, vendor, and lead time where available. An absent lead time prompts a single question, and the answer is kept. These requirements come from inventory-planner, a skill in Anthropic's Small Business plugin.